Getting a logo or image onto physical goods such as t-shirts, hoodies, hats, mugs, stickers and plushies is the job that one Claude marketplace plugin advertises. The plugin is Fourthwall, and its listing says that the starting artwork can become those items or any other swag or apparel the user has in mind, made from inside Claude.